**Catching broken frontmatter in a Claude Code plugin**

*I'm about to share my first Claude Code plugin. It has a few skills, an agent and some hooks, and I'm nervous about a YAML typo hiding somewhere. Is there a checker?*

Run the validator:

```
claude plugin validate
```

Claude Code 2.1.77 (March 17, 2026) improved this command so that it checks the frontmatter of skills, agents and commands, along with the `hooks/hooks.json` file. It catches two kinds of problems there: YAML parse errors and schema violations. That covers the pieces you listed, including the typo you're worried about. These checks arrived in 2.1.77, so make sure `claude --version` reports that release or a later one before relying on them.